To get a Zoom access token for a backend service, the app trades its three credentials at Zoom's token endpoint. The account ID travels in a form-urlencoded body:

```
grant_type=account_credentials&account_id={accountId}
```

The other two credentials go in the header `Authorization: Basic` followed by base64 of `clientId:clientSecret`, and the request also carries `Content-Type: application/x-www-form-urlencoded`. It is sent by POST to `https://zoom.us/oauth/token`. This is the token step of Server-to-Server OAuth in the Authentication Guide of the Zoom plugin for Claude.